A chess coach's hobby project has `claude-opus-5-6` annotate students' games. It compiled fine until he added a custom HTTP header the way he sets most C# properties, inside braces after the client's type name:

```csharp
// Does not compile:
var client = new AnthropicClient { ExtraHeaders = ... };
```

In the Anthropic C# SDK that form is a compile error. `ExtraHeaders` is set on a `ClientOptions` object, and that object is handed to the `AnthropicClient` constructor. The working file also has `Anthropic.Core` among its imports:

```csharp
using System.Collections.Generic;
using Anthropic;
using Anthropic.Core;

AnthropicClient client = new(new ClientOptions
{
    ExtraHeaders = new Dictionary<string, string> { ["anthropic-workspace-id"] = "wrkspc_..." },
});
```

A client constructed like this attaches the header to each Claude API request it sends, so the annotation calls through `client.Messages.Create` need no edits.